**Q: I feel like I approve the same harmless commands in Claude Code fifty times a day. Writing the allowlist by hand sounds tedious. Can it work out what I usually approve?**

A skill for this arrived in Claude Code 2.1.111 (April 16, 2026). Run it like a slash command:

```
/less-permission-prompts
```

It scans your transcripts for common read-only tool calls, covering both Bash commands and MCP (Model Context Protocol) tools. From what it finds, it proposes a prioritized allowlist for `.claude/settings.json`, meaning a ranked set of calls to permit so that you see fewer permission prompts. Its scope is read-only calls, and its output is a proposal for that settings file.